**Q: Claude Enterprise, no SSO, invite link is off. Where's the switch?**

Invite links are disabled by default on Claude Enterprise plans that don't use SSO (single sign-on), so someone has to enable them. There are two places to do it.

If you're an Admin, open Organization settings > Members, click "Add member," go to the "By invite link" tab, and turn on Invite link.

Owners and Primary Owners have a second route as well: they can enable invite links in Organization settings > Organization and access.

Once it's on, you can share the link so that teammates join the organization without individual email invitations.